**Empty text blocks in a user's remote session message**

Claude's apps add some notes for the assistant to a user's message without showing them to the user. When the Compliance API's Retrieve remote session messages endpoint spots such a note by exact wording, it withholds the words, returns the `text` block empty, and sets `added_as_context: true`. Read the flag with care in both directions. A wording match is no proof of an app's authorship, and an unflagged block may still be added text, including some app notes, which come through in full. The flag is never true on assistant messages.